Zoom Agentic Search, an AI enterprise search product powered by Claude, accepts questions written in natural language. A user asks in plain language and gets back a synthesized response. That response is drawn from the user's meetings, notes, chat threads and documents. The Claude Marketplace listing for the product presents this capability under the heading "Ask in plain language."